**Beta name is spelled right, still a 400 from the Claude API. Why?**

*I've compared my `anthropic-beta` value with the documented name character by character, twice, and even had a colleague look. The Claude API still rejects the request with a 400. What else could it be?*

Your organization may not have access to that beta. The Claude API returns a `400` error in two related cases: when the name in the `anthropic-beta` header is invalid, and when it names a beta that your organization can't use. Because both cases give the same status code, the `400` alone doesn't prove a spelling mistake. With the name confirmed as exact, missing access is the next thing to suspect. If this is affecting production, contact support at https://support.claude.com/.